The Claude Android app was pitched by Anthropic as something to use "for work or for fun." The July 16, 2024 announcement gave four example uses: drafting a business proposal between meetings, translating menus while traveling, brainstorming gift ideas while shopping, and composing a speech while waiting for a flight. Anthropic placed these under the heading "Talk to Claude from anywhere."